**How to run a Claude Agent SDK agent once in Docker**

These steps come from the Claude Cookbook notebook "Hosting your agent" (May 22, 2026), which deploys a Python research agent built with the Claude Agent SDK. They produce an *ephemeral* deployment: a container that reads a prompt from an environment variable, runs the agent one time, prints the result and exits. No server, sessions or state are involved. Run every command from the `claude_agent_sdk/` directory.

**1. Create the environment file.** Copy the example, then edit the copy and set `ANTHROPIC_API_KEY`. The file `hosting/.env` is gitignored.

```bash
test -f hosting/.env || cp hosting/.env.example hosting/.env
```

**2. Pick a model.** Left alone, the hosting layer uses `claude-sonnet-4-6`, which keeps test requests cheap. To reproduce the original research agent's configuration exactly, add this line to `hosting/.env`:

```bash
MODEL=claude-opus-4-6
```

**3. Build the image.** It bundles the agent, the Claude Agent SDK and the Claude Code CLI, which the SDK drives under the hood.

```bash
docker build -f hosting/Dockerfile -t research-agent .
```

The trailing dot makes `claude_agent_sdk/` the build context. Building from `hosting/` is wrong, since the image needs `research_agent/` and `utils/` as well.

**4. Run one prompt.**

```bash
docker run --rm --env-file hosting/.env \
  -e PROMPT='What is the Claude Agent SDK, in one paragraph?' \
  research-agent
```

An agent whose job is "take input, produce output, stop" needs nothing beyond this pattern. Invoice processing, nightly report generation, batch translation and one-off analysis all have that shape.